Signing a user of an organization out has its own endpoint, POST /v1/organizations/users/{user_id}/sign_out, separate from the DELETE request that removes a user. Go developers reach it through the beta part of the Anthropic Go SDK, where the method is `client.Beta.Organization.Users.SignOut`. After the context and the user ID, it requires a third argument of type `anthropic.BetaOrganizationUserSignOutParams`. A `*anthropic.BetaOrganizationUser` and an `error` are returned.

```go
// body is an anthropic.BetaOrganizationUserSignOutParams
user, err := client.Beta.Organization.Users.SignOut(ctx, userID, body)
```